**Q: Hi! Some `view` calls from Claude's text editor tool come with a pair of numbers and others don't. What do I do in each case, and do the numbers ever apply to folders?**

The pair is `view_range`, an optional array of two integers giving a start line and an end line. Without it, a `view` of a file reads the whole file. With it, only those lines are wanted. Lines are 1-indexed, and -1 as the end line means the end of the file.

```json
{"command": "view", "path": "primes.py", "view_range": [1, 14]}
```

That `input` asks for lines 1 through 14. Folders work differently, since `view_range` applies only to files. A directory request to `str_replace_based_edit_tool` looks like this, and your application answers it with a listing of the directory's contents:

```json
{"command": "view", "path": "src/"}
```